A backend developer triaging bugs notices that Claude reaches for the same saved procedure several times in one Claude Code session. Sometimes a brief note appears, and other times the whole text is added again. She wants to understand what is using her context.

This is how Claude Code handles a skill that Claude re-invokes. It compares the skill's rendered content, meaning `SKILL.md` after substitutions, with the copy already in context. If the two are identical, Claude Code adds a short note that the skill is already loaded and no second copy. If they differ, it appends the full content again. The content differs when the arguments changed or when a dynamic context command in the skill produced new output. A triage skill whose body includes a new issue number each time is therefore appended in full each time.